`NewToolResultBlock`, a helper in the `anthropic` package of the Claude Go SDK, takes three arguments in this order: `toolUseID`, `content` and `isError`. From them it builds a `tool_result` block, typed as a `ContentBlockParamUnion`. The first argument is the `tool_use_id`, and the value to supply is `block.ID` from the block in which Claude made the tool call.

```go
toolResults = append(toolResults,
    anthropic.NewToolResultBlock(block.ID, result, false))
```